An administrator may allow a plugin marketplace in Claude Code managed settings and find that it never shows up on developers' machines. Allowing a source only permits it; nothing is registered that way. The opposite mistake also fails: a marketplace declared for registration whose source is missing from the allowlist gets refused, even though it comes from the managed policy. A working setup needs a matching entry in the `strictKnownMarketplaces` allowlist together with a registration entry in `extraKnownMarketplaces`.